**Two teams each built an agent named "Reviewer", and a colleague named a third one "self". Can all three go on one Claude Managed Agents roster?**

Not with those names. On a multiagent roster (beta), the list of agents a coordinator may delegate to, names must be unique, so the two reviewers need distinct ones such as "Concurrency reviewer" and "Style reviewer". That also helps the coordinator, which picks agents by name and description. Rename the third as well: don't name an agent `self`.

If your colleague wanted the coordinator to spawn copies of itself, that is done with the roster entry `{"type": "self"}`, allowed at most once. The coordinator sees that entry under its own name, so a coordinator called "Engineering lead" finds "Engineering lead" listed among its options.